Whether to accept lower-confidence material in a case timeline is a lawyer's decision, not something the tool building the timeline should settle. So when a period yields fewer documents than expected, a custodian's mailbox can't be reached, or a production has yet to arrive, Claude is told to report its findings and stop, and to ask before drawing on web search, public record search or model knowledge about the matter. Anthropic's litigation-legal plugin, in the anthropics/claude-for-legal repository, calls this the "no silent supplement" rule of its `/chronology` skill.